**`--retire-at`**

`--retire-at <epoch-seconds>` gives a Claude Code self-hosted runner a time to retire. Pass it when your infrastructure destroys hosts at a known wall-clock time with no signal, or with a grace period too short to drain, as with a sandbox lifetime cap or spot-instance reclamation. Set it a few minutes before that time. A turn that outlives the kill is still lost. If the flag is absent, a signal-less kill looks like a crash: the control plane records a lost worker, and the session requeues to another runner. Self-hosted environments are in public beta on Team and Enterprise plans.